The **Jira & Confluence** connector in Claude Tag reaches new and existing threads differently once it has been added. In a channel where the connector is on, any new thread picks it up on its own, with no extra step. A thread that already existed needs a prompt: ask Claude to use the service by name, for example by saying "Jira" or "Confluence" in your request. The connector covers both products on the same Atlassian Cloud site.